**How would I check where an answer came from when Claude uses Motherboard?**

Look at the citation. According to the Motherboard connector's listing in Claude's marketplace, every answer Claude gives through the connector can cite the exact item it was drawn from, whether that is a record, an SOP (standard operating procedure) or a document page. The citation comes with a link back to Motherboard, the service knowledge platform where your company keeps that material. If Claude describes a maintenance step, for instance, the citation can point to the specific manual page or SOP behind it, and you can follow the link to read the original in Motherboard.